API tracing is the form of OpenTelemetry tracing in which the Claude API itself produces the traces. It is set up by adding a destination, either in the Claude Console or with the Admin API. Admin permission is required. That requirement also holds when API tracing is combined with SDK tracing from the Anthropic SDK, even though SDK tracing alone needs no permission.